**The `latest` channel of the Claude Code apk repository**

The `latest` apk repository gives Alpine Linux installations of Claude Code every release as soon as it ships. Moving to it from `stable` takes two edits to `/etc/apk/repositories`: `sed` deletes the stable line, and `echo` appends the latest one.

```sh
sed -i '\|downloads.claude.ai/claude-code/apk/stable|d' /etc/apk/repositories
echo "https://downloads.claude.ai/claude-code/apk/latest" >> /etc/apk/repositories
```

Upgrades are applied with `apk update && apk upgrade claude-code`.